**Do I have to strip tool search out before submitting a batch?**

*I assumed anything that runs a search mid-request would only work in live calls. Our nightly job goes through the Message Batches API, so I was about to build a second version of each request with no deferred tools.*

There's no need for a second version. The Claude API's tool search tool, a server-side tool that lets Claude search your catalog and load only the definitions it needs, is allowed in requests submitted to the Message Batches API. Include the search tool alongside your tools marked `defer_loading: true`, and leave the search tool itself non-deferred, because a request in which every tool is deferred returns a 400:

```json
{
  "type": "tool_search_tool_regex_20251119",
  "name": "tool_search_tool_regex"
}
```